**How many models do adaptive thinking on Azure-hosted Foundry versus Anthropic-hosted? Any Azure-only ones?**

Seven against seventeen, and none is Azure-only. Through the Messages API, Microsoft Foundry (hosted on Azure) lists 7 Claude models for adaptive thinking, the feature that lets Claude judge per request whether reasoning is needed and how long it should run. They are Claude Opus 5.5, Claude Opus 5, Claude Opus 4.8, Claude Sonnet 5.6, Claude Sonnet 5.5, Claude Sonnet 5, and Claude Haiku 5.5. Microsoft Foundry (hosted on Anthropic) lists 17 models, and each of those 7 is among them. The Azure-hosted list is therefore a subset of the Anthropic-hosted one, which adds 10 more models.